# Notes on safeguards and staged changes in Claude Commerce Agents

In Anthropic's `commerce-agents` repository, every write by the merchant agent is a staged change that waits for a person's approval. The merchant approval gate runs inside the tool call, as do fencing, provenance gates, caps and memory validation. These rules hold whether the agent runs on the Messages API, the Agent SDK or Managed Agents. Analysis budgets and memory extraction are different, since they are features of a runtime.

The Agent SDK path shows approval in a terminal. There the SDK drives the loop over the same prompt, skills and tools, and nothing runs once the turn ends.

```bash
python merchant-agent/runtime-agent-sdk/main.py          # approves staged changes with y/N
python shopping-agent/runtime-agent-sdk/main.py --once "a two-person tent under $250"
```

The `--once` form sends the shopping agent a single prompt.

Two fictional verticals both deal with fees:

- **ACME Mobile, `examples/telecom/`.** Fee disclosures on the storefront are server-authored, alongside account context and a plan matrix. In the portal, regulated fees are protected, price moves state the lines they affect, and staff can review plan mix.
- **ACME Tickets, `examples/entertainment/`.** The storefront gives all-in fee disclosures and supports timed holds, waitlists, transfers and a venue map. Portal price moves preserve fees, hold releases add real capacity, and staff can follow event pacing.

Two conditions apply to the examples as shipped: they have no authentication, and the MCP servers bind to loopback. `docs/safety.md` lists every rule with its module and paths and names what a deployment adds first.